Sanjay's company negotiated its Claude Code usage through one cloud vendor, but he keeps finding company laptops configured to use other providers. As the person who manages those devices, he wants the choice enforced instead of requested.

The `allowedProviders` key does this. Set in Claude Code's endpoint-managed settings, it limits which API providers a managed machine may use. It requires Claude Code v2.1.285 or later, so Sanjay checks versions across the fleet first. To permit only Amazon Bedrock, his `managed-settings.json` contains:

```json
{
  "allowedProviders": ["bedrock"]
}
```

One consequence deserves attention. When Desktop is signed in to claude.ai, a Cowork session running directly on the user's machine counts as `"anthropic"`, so a list that omits that value in an MDM policy or managed settings file refuses the session.